A brewery's production software lives in three places: label-copy generation in containers, a recipe assistant on a rented virtual machine, and a tank-log summarizer on a physical server in the cellar. A sister brand has a container cluster too, with no separate identity system on it. All four call the Claude API.

Workload Identity Federation (WIF) with SPIRE, the reference implementation of the SPIFFE workload identity standard, applies wherever SPIRE Agent runs. That includes Kubernetes pods, virtual machines and bare-metal hosts, so the brewery's three workloads can follow the same setup, each presenting a JWT-SVID (a signed SPIFFE identity token).

The sister brand's Kubernetes cluster has another route. A cluster that doesn't run SPIRE can authenticate with its native projected service-account tokens through WIF with Kubernetes.